**Unrecognized values in plugin marketplace responses**

A client parsing `GET /v1/organizations/plugin_marketplaces` in the Claude API's Plugins API (Claude Enterprise only) may meet a string that matches none of the named options. This happens because any value the API has not yet named is passed through exactly as stored. Code that assumes a fixed list should allow for an unknown entry in the three affected fields: `default_installation_preference`, `source` and `sync_status`.